With her CA files in `data/`, a developer on a fitness-class booking agent needs a server certificate that colleagues can reproduce on older and newer OpenSSL alike. She is manually provisioning the Helm chart for MCP tunnels on Claude Platform (research preview). A tutorial suggests `-copy_extensions`, which exists only in OpenSSL 3.0+.

Passing the extensions with `-extfile` also works on OpenSSL 1.1.x. With `TUNNEL_DOMAIN` exported, she writes the extension file, creates the key and signing request (CSR), and signs it with the CA:

```bash
cat > data/tls.ext <<EOF
subjectAltName = DNS:${TUNNEL_DOMAIN},DNS:*.${TUNNEL_DOMAIN}
authorityKeyIdentifier = keyid,issuer
extendedKeyUsage = serverAuth
EOF

openssl req -newkey rsa:2048 -nodes \
  -keyout data/tls.key -out /tmp/server.csr \
  -subj "/CN=${TUNNEL_DOMAIN}"
openssl x509 -req -in /tmp/server.csr \
  -CA data/ca.crt -CAkey data/ca.key -CAcreateserial \
  -out data/tls.crt -days 90 \
  -extfile data/tls.ext
```

The resulting `data/tls.crt` is valid for 90 days, and its SAN includes the required `*.<tunnel-domain>` wildcard.